**Keeping Claude Desktop's policy in effect alongside Claude Code managed settings**

On a Claude for Government device with both Claude Desktop and Claude Code managed settings, the policy that Claude Desktop provides, Code's sandbox among it, can end up ignored by Claude Code. The remedy places that policy as a layer beneath the managed settings wherever they govern Claude Desktop's sessions. An administrator does this by adding one key, `parentSettingsBehavior`, with the value `"merge"`:

```json
"parentSettingsBehavior": "merge"
```